**Q: Latency-sensitive autocomplete on Claude Sonnet 5.5. I want zero deliberation before the reply starts. Which `thinking` value do I send?**

Send `between_tools`, and set effort to `high` or below:

```json
{
  "thinking": {"type": "between_tools"},
  "output_config": {"effort": "high"}
}
```

That combination turns off up-front thinking on Claude Sonnet 5.5. The value you might reach for first, `{"type": "disabled"}`, is rejected by this model on the Claude API with the following message:

```text
To turn thinking off on this model, send "thinking": {"type": "between_tools"} instead of {"type": "disabled"}. The model does not think before responding. The short updates it writes between tool calls come back as thinking blocks.
```

Note the last sentence: when Claude Sonnet 5.5 uses tools in this mode, its brief updates between tool calls still arrive as thinking blocks.